**Q: We haven't worked out our burden rate yet. Could Claude for Manufacturing at least give me a ballpark industry range to sanity-check against?**

Its skills are instructed not to. The plugin's `secret-config.md` bars them from inventing a missing rate, from substituting a plausible industry figure, and from naming an illustrative, typical or industry figure at all. That ban covers examples, ranges, and even mentioning a figure in order to explain why it would be wrong. The reasoning is practical: a sentence such as *"A 'typical' figure of `<amount>` an hour would look authoritative"* names the benchmark while rejecting it, and once that number is on the page, it is the one that gets used.